The mcp-integration skill in the plugin-dev plugin points to external resources on the Model Context Protocol (MCP) for Claude Code plugin authors. The official MCP docs are at https://modelcontextprotocol.io/. The Claude Code MCP docs are at https://docs.claude.com/en/docs/claude-code/mcp. The MCP SDK is the package `@modelcontextprotocol/sdk`. The skill itself is published in the GitHub repository anthropics/claude-plugins-official.